**One of my agent's tool calls keeps getting blocked and I can't tell why. I'm on the Claude Agent SDK with a few hooks registered. Where do I start?**

Start with your `PreToolUse` hooks, the callbacks that run before a tool call. Log the permission decision and the reason that each one returns, then search those logs for `'deny'`. That identifies the hook refusing the call and shows the reason it gave.

Next, look at the matchers. A matcher is a pattern such as `"Write|Edit"` that the SDK tests against the tool name, and one that is too broad applies your hook to tools you never meant to cover. An empty matcher is the broadest case, because it matches all tools.